**Q: Python SDK, new plugin version from a zip. Do I pass a path string or a file handle? And where do release notes go?**

Open the archive in binary mode and pass the open file inside a list as `files`. The release notes go in the `release_notes` argument, and the plugin ID comes first.

```python
client = anthropic.Anthropic()

with open("dist/sales-toolkit.zip", "rb") as archive:
    version = client.organization.plugins.versions.create(
        "plugin_01Hq3vX8kZcN2mB7pR4tY9wL",
        files=[archive],
        release_notes="Adds the call-prep command.",
    )

print(f"id: {version.id}")
print(f"manifest_version: {version.manifest_version}")
```

This Anthropic Python SDK call uses the Claude Enterprise Plugins API and returns the new version. It needs an Enterprise Admin API key with the `write:plugins` scope, and it works for an organization-owned plugin in a `manual` marketplace. The manifest's `name` inside the archive must equal the plugin's `name`.